**Set `OTEL_EXPORTER_OTLP_METRICS_ENDPOINT` to our collector's base URL in a gateway policy. Metrics still go via the relay. What's wrong with the URL?**

It lacks the path. Claude Code uses a per-signal variable as written, so include the full path, such as `https://otel-collector.example.com:4318/v1/metrics`. The general `OTEL_EXPORTER_OTLP_ENDPOINT` differs, since Claude Code appends the signal path to it.

For Claude apps gateway sessions to export directly (Claude Code v2.1.265 or later on the developer's machine), the URL must:

- Use `https://`, or `http://` to a loopback address
- Resolve to a path ending in `/v1/<signal>`, with no query or fragment
- Not be the gateway's own host, because such an endpoint keeps the relay path and its session token

A failed check keeps that signal on the relay.